**Sessions that won't start because a download is blocked**

When a network stops Claude Desktop from fetching the current Claude Code, a session in a third-party (3P) deployment may not start at all. Allowing `downloads.claude.ai` resolves the block, and on macOS and Windows the offline installer is an alternative. The refusal dates from 2026-12-15, when v19.28495.1 stopped sessions from starting on too old a copy after a failed download. The cutoff is any Claude Code older than 2.1.308.